**Task fit as a reason for model defaults in Claude Enterprise**

Task fit is one of the two main reasons, alongside spend, to set model defaults or restrictions in Claude Enterprise. It means matching the model to a group's work. Coding teams may get more from starting on the most capable model, whereas a team doing routine drafting may not need that capability. A default set by role starts each group on the model suited to what it does. A restriction keeps a costly model out of the picker for a group that won't gain significant benefit from it.